**Claude is imprecise on tiny targets in a big image**

*Large panels get good boxes, but small icons in my huge screenshots are sloppy. Any trick?*

Downscaling is the likely cause. When Claude shrinks an image to fit the model's limits, small elements lose coordinate precision. The Claude API leaves you two options.

One is to crop the area you care about and send only the crop. The returned coordinates are then relative to the crop, so offset them by the crop origin, meaning the position of its top-left corner in the full image.

The other is to choose a model on the high-resolution tier, which accepts up to 2,576 px per edge and 4,784 visual tokens, compared with 1,568 px and 1,568 tokens on the standard tier.